While planning an eval interview for a Claude-based pet-adoption matcher, an engineer drafts six questions to send at once. One has seven choices, and every question ends with "Other".

The draft needs trimming for `AskUserQuestion`, the tool that `/claude-api build-eval` uses to present decisions as clickable choices. One call batches up to four related questions, so six need at least two calls. Each question gets two to four concrete options, with the recommendation first and labelled "(Recommended)". The hand-written "Other" entries should go, because the tool appends a free-text option automatically. A trimmed question might read:

```
Where should inputs come from?
- Past adopter questionnaires (Recommended)
- Cases written by shelter staff
```

A user whose answer fits neither choice types it into the appended option. In headless runs the tool may be unavailable, and the interview then asks one short question at a time.